**`app.downloadFile`: several files, one request at a time**

`app.downloadFile` accepts several files in the `contents` of a single request, and Claude lists them in a **Download files** dialog. An MCP App should not overlap requests, though: it waits for the result of one before sending the next. If a view, one rendered instance of the app's UI in Claude, sends a second request while the **Download file** dialog is open, one of the two requests ends with `isError: true`. In a multi-file request, a single refused file causes Claude to refuse the whole request.